# Network review: ingress rules for spans from Claude Platform on AWS

A team on Claude Platform on AWS wants Claude's OpenTelemetry spans delivered to a collector behind its edge proxy. The *destination* is the configured OTLP endpoint and its request headers. Four proposed proxy rules were reviewed.

**Rule 1: allow only the source IP addresses seen last week. Rejected.** On Claude Platform on AWS, deliveries can come from changing addresses. Authenticate them with a request header rather than an allowlist.

**Rule 2: require a bearer token in `authorization`. Approved.** The token has to fit the destination's limits: a value of up to 4,096 bytes under a name of up to 128 bytes. A destination carries at most 20 headers, with 16,384 bytes for all names and values combined, and its endpoint URL can have 2,048 characters.

**Rule 3: send unauthenticated requests to the login page with a `302`. Rejected for this route.** A `3xx` answer makes the API disable the destination, so a mistyped token would switch export off. Return `401` instead. The token still needs a prompt fix, because 24 hours in which all deliveries fail also disables the destination.

**Rule 4: refuse compressed bodies with `415`. Workable but wasteful.** Deliveries are gzip-compressed and marked `Content-Encoding: gzip`. A `415`, like `400`, `406` or `422`, causes an immediate uncompressed resend of the same spans, and later requests to that destination usually stay uncompressed for about a day.

To pick these requests out in proxy logs, filter on `User-Agent: Claude-Platform`, which every delivery carries.